A fallback model chain in Claude Code, set with `--fallback-model` or the `fallbackModel` setting, stays invisible until it is used. Claude Code does not confirm the chain at startup, and `/status` does not display it. In an interactive session, a notice appears when Claude Code switches models, and that notice is the first visible sign that a fallback is configured.